At two in the morning, on-call engineer Dele is tracing a failing job at a ticketing company. He has the ID of the job's machine identity and the ID of the Claude workspace, and he wants to look up that one membership instead of the whole roster.

Get Service Account Workspace Member, in the Claude API's beta organization API, retrieves a single service account as a member of a workspace. Both identifiers go in the path:

```
GET /v1/organizations/workspaces/{workspace_id}/service_accounts/{service_account_id}
```

The trailing `{service_account_id}` distinguishes this call from the List endpoint, which stops at `/service_accounts`. Dele needs an OAuth access token with the `org:admin` scope to make the request. Running `ant auth login --scope org:admin` provides one, as does a workload identity federation rule. Admin API keys are not accepted by this endpoint.